The Claude marketplace listing for Eddie AI, a plugin for cutting interview footage, offers three sample requests that a user can make to Claude once the footage is uploaded to Eddie and Claude has the project link. The first is a search: "Find every answer about pricing." The second asks for a short story: "Make a 90-second story that opens on the strongest line." The third asks for a different format: "Cut a vertical version with captions."